`adaptive` is a thinking type in the Claude API. It refers to adaptive thinking, in which Claude determines for each request whether to think before answering. It is not one of the effort levels. Effort is a different control that sets how many tokens Claude spends on the whole response, and `high` is an example of a value that does belong to effort.